Answers that a customer sends back are folded into the existing inquiry in the claude-for-manufacturing plugin; they do not start a second one. The intake form logs each of them, dated and with a `source_ref`, under `answers_received`. If the inquiry goes stale, `stale_since` must give the time. An inquiry can be `open`, `stale` or `superseded`, but `customer-inquiry-intake` never marks it `closed` or `declined`. The field that holds this lifecycle value is `inquiry_state`.